**PDF support in Claude on Amazon Bedrock**

PDF support in Claude on Amazon Bedrock lets Claude read and analyze PDF documents as easily as it handles images. A developer places the PDF in a user message next to a text instruction, and Claude works from the document's content to produce its response. This capability enables three broad kinds of workflow: document analysis, summarization, and question answering about what a document says.